Claude Tag, which puts Claude to work in a team's Slack channels, organizes its settings in a tree: one root for the whole organization, then every paired workspace, then the channels inside each workspace. The root is named `Slack`, and each entry in the tree is called a scope. To see this tree and open the page for any single scope, an admin goes to Claude's access in the Claude Tag admin console and selects the Channels tab.